**How can I see what Claude Tag can reach from a given Slack channel, and where that access came from?**

As an admin, go to `claude.ai/admin-settings/claude-tag`, open the channel from the **Channels** tab under **Claude's access**, and read the channel's **Claude's access** table. It lists the access that reaches that channel. An item brought by a bundle (a group of access items applied together) appears under that bundle's row. To trace the origin, use the **Inheritance** column: for each bundle, and for each item outside a bundle, it shows whether it was added on the channel's page or inherited from the workspace or from **Slack**.